`add_beta()` on the params builder names the beta API feature that a request uses in the Anthropic Rust SDK, which is itself in beta. It takes an `AnthropicBeta` value such as `AnthropicBeta::ContextManagement2025_06_27`. The request is then built with the types in `anthropic::types::beta`, for example `BetaMessageParam`, and sent to the Claude API through `client.beta()`.

```rust
let question = BetaMessageParam::user("Hello, Claude");
let params = MessageCreateParams::builder()
    .model(Model::ClaudeOpus5_6)
    .max_tokens(1024)
    .messages([question])
    .add_beta(AnthropicBeta::ContextManagement2025_06_27)
    .build();
let message = client.beta().messages().create(params).await?;
```